**A small first project for learning to extend Claude Code**

Ravi is a bootcamp student who is curious how many tools Claude uses on a task. He wants to build the counter by hand so that he understands the parts.

He needs a Claude Code mod, a plugin whose code Claude Code calls when events happen (v2.1.287 or later). The tutorial mod `first-mod` counts Claude's tool calls, shows the count beside the spinner while Claude works, and adds a `/tally` command that prints it. It takes three files:

```text
first-mod/
├── .claude-plugin/
│   └── plugin.json
└── hooks/
    ├── hooks.json
    └── register.js
```

`plugin.json` is the plugin's manifest, `hooks.json` points to the code file, and `register.js` is the code itself, called the hooks module. In Bash or Zsh, Ravi creates the directories with:

```bash
mkdir -p first-mod/.claude-plugin first-mod/hooks
```